`data_retention_exemption` statuses have to be rechecked on a schedule by any platform whose customers (end customers) applied to Anthropic for zero data retention (ZDR) on the Claude API. The status sits in each end customer's user profile, and it can change because Anthropic is able to withdraw an approval. Sending a request through the wrong workspace produces no error, so the traffic itself gives no warning. Once a check finds anything other than `active`, the platform returns that end customer's requests to its workspace with 30-day retention.